Jira, JAMA, GitHub, TestRail, Polarion, and Azure DevOps appear together on a Claude marketplace page as the toolchain across which compliance questions can be answered. A team working in those six systems could, by that page's account, ask a single compliance question and get an answer covering them. The page in question is the listing for Ketryx, and the product it describes is Ketryx MCP.